A biomedical engineering student is planning a study of a sensor that stays in the body for six weeks. She asks which features push a device into the higher-risk category.

The IDE risk assessment in the clinical-trial-protocol skill, part of Anthropic's anthropics/healthcare repository, sorts devices into Significant Risk (SR) or Non-Significant Risk (NSR). A "yes" to any of four questions counts as an SR signal:

1. Is the device implanted: permanent, more than 30 days, or an invasive implant?
2. Does it sustain or support life?
3. Is it of substantial importance to diagnosis or treatment?
4. Could failure cause serious injury or death?

Six weeks exceeds 30 days, so her sensor raises the first signal. A fifth factor is precedent: Claude is told to check whether similar devices were classified as SR or NSR and to match that precedent.